**Is there an `ANTHROPIC_GOOGLE_CLOUD_`-style variable for credentials?**

*I see variables with that prefix for project, workspace ID, location, and base URL. By that pattern, one should point at my service account's key file, but I can't find it.*

The pattern stops short of credentials. The SDK client for Claude Models on Google Cloud (Anthropic managed) has no credential environment variable of its own. It relies on Application Default Credentials (ADC), Google's standard lookup, so use ADC's variable and give it the path to the key file:

```bash
export GOOGLE_APPLICATION_CREDENTIALS=/path/to/service-account-key.json
```

ADC is the last source that the client checks. A token provider or a Google credentials object passed when you create the client would be used ahead of this key file.